An operator reviewing what an agent is about to do in Claude Managed Agents may find a tool call paused for approval. That pause happens under `always_ask`, and it also happens under `auto` if the server arrived at no determination. Whether the operator allows the call or refuses it, the application reports the decision with the same event type, `user.tool_confirmation`, sent to the session's events endpoint at `POST /v1/sessions/{id}/events`.